**Finding missing Zoom scopes before a multi-step operation starts**

When several Zoom API calls run as a chain, each step may need different scopes. An application can check them all up front by collecting each step's `requiredScopes` into one Set and filtering out those the token already has. If nothing remains, the result is `{ valid: true }`. Any gap produces this result instead:

```javascript
    return {
      valid: false,
      missingScopes,
      message: `Cannot complete operation chain. Missing scopes: ${missingScopes.join(', ')}`
    };
```

The Zoom plugin's authorization-patterns reference names this example function `validateChainPermissions(operations, tokenScopes)`.